**Measuring an agent's work on one trigger**

In Managed Agents, a trigger such as a message leads the agent to work on a session thread. The stretch from the thread entering `running` until it leaves `running` is called a turn. OpenTelemetry traces from the Claude API give each turn its own span, with the span kind `INTERNAL`. To see that unit of agent work in a trace, look for spans named `anthropic.session.turn`.